**My SDK doesn't recognize scope_id**

*I'm trying to list a Claude Managed Agents session's output files, and `scope_id` isn't in the types for the file list call. Did I get the name wrong?*

The name is right, so check your installed version. The Files API `scope_id` filter requires one of these:

- TypeScript: `@anthropic-ai/sdk` >= 0.88.0
- Python: `anthropic` >= 0.92.0

Older versions don't type `scope_id`, which matches what you're seeing. After upgrading, set `scope_id` to the session ID and pass the beta value `managed-agents-2026-04-01` explicitly. In TypeScript that means adding `betas: ["managed-agents-2026-04-01"]` to the `client.beta.files.list` call, since the files namespace won't add the header for you.